"One model, two ways to think" was the phrase Anthropic attached to a Claude release on February 24, 2025. The first way was a near-instant reply. The second was extended thinking, displayed one step at a time. Both came from the same model, Claude Sonnet 3.7, which Anthropic presented on launch day as the most intelligent model it had released up to then.